Henrik is a systems administrator trying Claude Code for the first time on a repository of server configuration scripts. A single wrong change there could take a service down, so he wants to see every edit and every command before it happens.

Manual mode is the permission mode for him. Permission modes in Claude Code decide which actions Claude can take on its own. In Manual mode, Claude asks for explicit permission before it edits a file and before it runs a shell command, so Henrik reviews each proposed step and decides whether it goes ahead. He shouldn't assume a new session begins this way, since the starting mode depends on his Claude Code version and settings. He can configure permissions in his settings file.